Claude for Financial Advisors is a plugin that includes eleven partner connectors, according to an entry in Anthropic's changelog on claude.com. The same eleven connectors are also listed in the Claude connector directory, so they appear in two places: in the directory and inside the plugin. The changelog entry carries the title "11 partner connectors for Claude for Financial Advisors."